A moving company's quote assistant team switched its reader from HTTP to the case files that Anthropic writes into their cloud bucket. The field names matched, yet the reader crashed on a closed case with no reason.

Safety Case files share names with the Safety Cases API (beta, part of the Compliance API), but four values behave differently:

- `status.reason` can be `null` in a file. The API always supplies one for a closed Safety Case.
- File times are whole seconds, while API times include fractions, as in `2026-11-23T18:42:07.106255Z`.
- `created_at` in a file can be slightly earlier than the API's.
- A file's `updated_at` moves only when Anthropic writes the file. The API's also moves when a Safety Notice, a message from Anthropic, names the Safety Case.

The reader needs a null check on `status.reason` and shouldn't expect timestamps to match the API's exactly.